Random selection and systematic selection are two of the sampling methods in the sox-testing skill of Anthropic's Finance & Accounting plugin. Random selection is the default for transaction-level controls: random numbers are generated to pick specific items from the population, with coverage ensured across the full period. Systematic selection applies to periodic controls. It takes items at fixed intervals from a random start point and ensures that all sub-periods are represented.